How a new medical device or investigational drug is classified, and which regulatory pathway applies to it, are questions that regulatory affairs professionals face when preparing a trial protocol. One sample skill for Claude addresses them by looking up FDA guidances relevant to the product. That lookup belongs to the Clinical Trial Protocol Draft Generation demo skill, which performs it while generating an initial phase 2 or phase 3 protocol draft.